**Q: I read about Anthropic's AI Fluency Index report, and it mentions a bunch of behaviors. Is there somewhere that lists all of them? I don't want to piece the list together myself.**

Yes, Claude Academy has one. Look for its tutorial on the behavioral indicators of the 4 Ds of AI fluency. That tutorial gives a full list of the AI fluency behaviors cited in the Anthropic Education Report: The AI Fluency Index, so you won't need to assemble them on your own. You'll find it at https://academy.claude.com/tutorials/the-4-ds-of-ai-fluency-behavioral-indicators.